# Decision guide: when a design Skill in Claude is the right tool

A Skill is a reusable package of instructions and reference files for Claude. These situations show where one fits visual work such as presentations, dashboards, reports and HTML pages.

**You write the same long design prompt again and again.** Clear instructions and examples do get good designs from Claude, but repeating detailed prompts and refinements is time-consuming and context-heavy. Capture the process in a Skill once, and activate it quickly in whichever conversation needs it.

**You need several rounds of prompting before a draft stops looking generic.** Move those rounds inside the Skill. A Skill can embed iteration as part of its own process and include quality-standard questions. These make Claude evaluate its work against standards and benchmarks, reject generic choices and opt for more creative, unique design decisions.

**The material to improve lives in another tool.** Combine the Skill with an MCP connector, which enables a tool for Claude to use. The two work alongside each other. With Google Drive connected via MCP, you can ask Claude to pull an existing presentation from Drive and improve it with the design Skill.

**You already have a Skill but keep making the same corrections.** Update the skill file itself so that it holds your evolving standards. After several uses, patterns appear: perhaps you consistently want bolder colors, tighter information density or specific typography. Write those preferences in, add new quality gates that matter to you, and include screenshots of work you love as reference examples. The Skill can become more personalized over time.